**Where to manage keys, usage, and billing for the Claude API**

Building on the Claude API brings some administrative tasks alongside the code: looking after API keys, following usage, and taking care of billing. Anthropic puts all three in one place, the Claude Console. When a developer asks where their Claude API keys are managed, the answer is the Console, and the answer is the same for a question about API usage or about billing for the API.